# Decision Guide: Applying `Me` Context to Sales Requests in the Common Room Plugin

`Me` is Common Room's object for the currently authenticated user. The partner-built Common Room plugin in Anthropic's knowledge-work-plugins repository has a `Me` context guide for Claude, and the questions below sort its instructions by situation.

**Is the request account research, prospecting, or another workflow that should be scoped to the user's territory?**
If so, `Me` has to be retrieved before the workflow runs. The guide uses the word "always" for this rule.

**Does the request concern an account that is missing from the user's segments?**
Segments are returned with `Me` and match the user's "My Segments" tab in Common Room. For an account outside them, Claude is told to note: "This account doesn't appear to be in your segments — would you still like me to research it?"

**Is the output a piece of outreach or a briefing?**
Claude should personalize it with the user's name, title and role. A drafted email can carry the user's name, and a weekly brief can refer to the user's territory.

**Is the user's Persona an AE or AM?**
The Persona is a field in the `Me` profile that influences how outputs should be framed. For an Account Executive or Account Manager, the emphasis goes on pipeline, deals, expansion and close timelines.

**Is the Persona an SDR or BDR instead?**
A Sales Development Representative or Business Development Representative should receive outputs centered on prospecting, warm signals and first-touch outreach.